**Finding API keys by the user or service account they act as**

An API key in a Claude API organization can act as a user, act as a service account, or act as neither. To list the keys that act as a particular user or service account, supply that ID to the List API Keys endpoint, `GET /v1/organizations/api_keys`. To find the keys acting as neither, supply an empty value instead. Both cases go through the same optional string-array query parameter, `principal_ids[]`.